Buried in a confidentiality agreement, a head of recruiting finds a clause that stops her company from approaching the other side's staff about jobs. This is an employee non-solicitation provision, and the `/triage-nda` skill in the Legal plugin of Anthropic's knowledge-work-plugins repository has a standard position on it: such provisions do not belong in non-disclosure agreements. The skill considers them appropriate in employment agreements, M&A (merger and acquisition) agreements, or specific commercial agreements.

The skill's redline approach is to delete the provision entirely. Should the counterparty insist on keeping it, the fallback has two parts. The provision is limited to targeted solicitation, so it does not cover general recruitment, and it is given a short term of 12 months. The skill assists with legal workflows and does not provide legal advice.